**Questions finance teams ask about drafting investment memos with Claude**

**Which customers can use this workflow?**
Drafting a memo from connected financial data uses capabilities available to Claude Enterprise customers. Connectors, which give Claude access to financial data providers, carry a further condition: they may require an existing subscription or license with the provider behind them.

**Does Claude need web access for the memo?**
Web Search is optional. Switching it on adds context about the company under evaluation. People on the new Claude experience have no toggle to look for, since Claude searches the web whenever doing so helps.

**Our committee wants slides as well as a document. Can Claude make them?**
Yes. In a follow-up message, ask Claude to convert the written memo into a PowerPoint presentation. It reorganizes the material into slides and builds charts that illustrate the main findings. You can state how many slides you want and what each should cover, such as a competitive comparison or a valuation summary.

**What does Claude for Financial Services add?**
It goes beyond the ability to connect to financial data tools in two ways. The first is specialized Skills for institutional-grade analysis and frameworks, with financial analysis and valuation as examples. The second is expert help with implementation, which takes the form of tailored onboarding, training and best practices.

**How should a team start?**
Run the approach on a single company evaluation. That trial shows how Claude handles your specific analytical needs.